On Claude Platform, Enterprise Frontier Safeguards (EFS), which is in beta, goes only to organizations that don't process protected health information (PHI) when they accept the terms. Turning on HIPAA readiness also makes an organization unable to get EFS. A Business Associate Agreement (BAA) with Anthropic leaves the PHI condition as it is. Holding a BAA has one more consequence: EFS is not currently available to that company on Amazon Bedrock or on Claude Models on Google Cloud (Google managed).